**Answering a slow job before it is finished**

Translators at an agency chat with an assistant that can machine-translate an entire manual or look up the available languages. Today the first action freezes the chat, lookups included.

Async tools on the Claude Messages API remove the freeze on models that support them. Anthropic's Python sample, built on `claude-opus-5-6`, has the same pairing. A call to its slow tool, `run_tests`, starts the work in the background and is answered at once with a running result:

```python
{
    "type": "tool_result",
    "tool_use_id": tool_use_id,
    "content": f"Started the tests of {package}. They are still running.",
    "status": "running",
}
```

A call to its quick tool, `list_packages`, gets its final result immediately, even while tests are in progress:

```python
{"type": "tool_result", "tool_use_id": call.id, "content": "api, web"}
```

The manual translation takes the first pattern and the language lookup takes the second. The SDK's tool runner doesn't support async tools, so the agency writes the loop itself.